The `command` field of a Claude Code subagent's hook entry names the script the hook runs, and the script's real path has to match it. No particular folder is required: the validation script can be created anywhere in the project. For the `db-reader` example subagent, the hook entry reads:

```yaml
hooks:
  - type: command
    command: "./scripts/validate-readonly-query.sh"
```

The script for that subagent therefore belongs at `./scripts/validate-readonly-query.sh`.